**`admin.pooled_conflict_rule` (Claude apps gateway)**

`pooled_conflict_rule`, in the `admin` block of a Claude apps gateway's `gateway.yaml`, sets the order in which the gateway tries a developer's pooled budgets, the monthly limits that whole groups spend against. It requires v2.1.319 or later. With `default_order`, the default, the largest limit comes first and equal limits go in ascending group-name order. With `priority_list`, the groups in `pooled_priority_order` come first in list order, followed by the other groups' budgets by group name.

```yaml
admin:
  pooled_conflict_rule: priority_list
  pooled_priority_order: [eng-platform, eng-all]
```